A data manager wants scientists outside his team to be able to reuse trial results later, and he needs wording that describes how the data will reach them. The FDA/NIH clinical protocol template, included in the clinical-trial-protocol skill in Anthropic's anthropics/healthcare repository, offers example text in Section 10.1.4 that is meant as a guide to customize.

In that example, data collected for the study are analyzed and stored at a Data Coordinating Center. After the study is completed, the de-identified, archived data are transmitted to and stored at a Data Repository, for use by other researchers, including those outside of the study. Permission to transmit data to the repository is included in the informed consent. The manager fills in placeholders such as `<specify name of Data Coordinating Center >` and `<specify name of Data Repository>` with the names for his trial.